**Triage compared with a formal FTO opinion**

The `fto-triage` skill in the `ip-legal` plugin of Anthropic's claude-for-legal repository performs freedom-to-operate (FTO) triage, a structured first look at patents that might block a product. It states plainly that it is not an FTO opinion. The table sets the two side by side as the skill describes them.

| | `fto-triage` | Formal FTO opinion |
|---|---|---|
| Nature | Structured first look | Professional legal judgment, usually by registered patent counsel |
| Patents covered | The 2–5 most plausible | Each relevant patent, from a comprehensive search |
| Claims covered | Each independent claim | Each claim |
| Analysis | Claim-chart first pass, element by element | Full claim construction and element-by-element infringement analysis |

Within the first pass, the skill sets an order of work. Claude is told to do a literal read first, to flag doctrine-of-equivalents issues as a separate matter, and to flag indirect or divided infringement.

Several questions are listed in the triage but left for a real FTO study to resolve. They are enforceability, prosecution history, IPR outcomes, license availability and the enforcement history of the assignee.

The two also differ in what an empty result means. When the triage reports "no obvious blocking patents," the skill says this "means the triage didn't find one — it does not mean the product is clear." The skill never concludes that a product is clear to launch. Its rule for doubtful cases is to flag them and leave the decision to patent counsel.